**Keeping cookbook orchestrators from over-granting tools in claude-for-legal**

Orchestrators must not over-grant tools in the managed-agent cookbooks of the `anthropics/claude-for-legal` GitHub repository. Write tools and MCP tools are therefore assigned to particular subagents (the leaves, under `subagents/*.yaml`), and the orchestrator in `agent.yaml` is limited to four local-only tools, namely `read`, `grep`, `glob` and `agent_toolset`. According to the `CLAUDE.md` at the repository root, this split is one of two cookbook rules, and the script that enforces both is `scripts/lint-tool-scope.py`.

```bash
# 2. Cookbook tool-scope lint (orchestrators must not over-grant tools)
python3 scripts/lint-tool-scope.py
```